An archived value on a project tag key's list stays archived when a caller tries to add the same value again. In the Claude API's beta organization reference, a value already on the list is returned unchanged, and that includes its archived state. Detecting this case means inspecting the response to `POST /v1/organizations/apps/project_tag_keys/{project_tag_key_id}/values`, the Add Project Tag Value endpoint, and the field to look at there is `archived_at`.